**Tutorials show two different `thinking` shapes for Claude, one "enabled" and one "adaptive." Are they interchangeable? I'm pretty lost.**

They aren't, and the model decides which one you use. Both request extended thinking, where Claude reasons before answering. Adaptive thinking is the recommended mode on Fable / Mythos 5/5.1/5.2, Opus 4.6+ and Sonnet 4.6+. On Claude Haiku 5.5 it is the only mode, and it is on by default. Older Claude models use the `enabled` form with a token budget, `budget_tokens`, which must be at least 1024 and less than `max_tokens`.

As arguments to `client.messages.create()` in the Python SDK:

```python
# Fable / Mythos 5/5.1/5.2, Opus 4.6+, Sonnet 4.6+, Haiku 5.5
thinking={"type": "adaptive"}

# Older models, for example with max_tokens=16000
thinking={"type": "enabled", "budget_tokens": 4096}
```